Claude in Excel learns patterns from the data already in a workbook and applies them to new entries. In Claude Academy's tutorial on ASC 606 revenue model validation, it analyzed the July and August journal entries, identified a revenue split of 80% Platform, 12% Support and 8% Services, and used the same split for the September entries that it added.